**Our inventory backend goes offline at night. Should I delete its tool definition so Claude quits using it? The conversation has async tools.**

Don't delete it. In the Claude Messages API, the way to stop Claude from calling a custom tool in a conversation with async tools is to keep the definition and withdraw the tool with a `tool_removal` block. Async calls that the tool already started still accept their late results after the withdrawal.

The `tool_removal` block belongs to mid-conversation tool changes, which are in beta, and a model may not have them. On a model without them, handle it in your tool loop: whenever Claude calls the inventory tool again, answer with a `failed` result that says the tool is no longer available.